An online bookshop wants to generate blurbs for a large sample of its catalog to see how Claude writes. The script uses the OpenAI SDK and posts to `/v1/chat/completions` at Anthropic's base URL. The engineer needs to know how fast it may run and starts hunting for limits specific to that path.

Anthropic's standard limits for the `/v1/messages` endpoint are the ones to look up. Requests sent through the OpenAI SDK compatibility layer, which lets OpenAI client code test the Claude API, follow those limits.

To pace the job, the script can read the fully supported response headers `x-ratelimit-remaining-requests`, `x-ratelimit-remaining-tokens` and `retry-after`. OpenAI's `x-ratelimit-limit-requests` and `x-ratelimit-limit-tokens` headers are not returned; the request limit appears in `x-ratelimit-requests` and the token limit in `x-ratelimit-tokens`.